Hannah, building a recipe-scaling assistant for a bakery, wrote a careful description of her arithmetic function and stored it in a Python list, yet Claude never asks to use it. Her request contains only the model, the token limit and the messages, so the list never leaves her script.

On the Claude API, tool definitions reach Claude through the `tools` parameter of the request. The Claude Cookbook calculator recipe (April 3, 2024) makes its first call with the Python SDK this way:

```python
message = client.messages.create(
    model=MODEL_NAME,
    max_tokens=4096,
    messages=[{"role": "user", "content": user_message}],
    tools=tools,
)
```

Here `tools` is the list of definitions, each with `name`, `description` and `input_schema`. In the recipe, `MODEL_NAME` is `"claude-opus-4-1"` and `user_message` is the person's question. Adding `tools=tools` is the line Hannah is missing.